`vo.embed` creates Voyage AI embeddings in the February 2024 Claude Cookbook Python notebook "Retrieval-augmented generation using Pinecone", where `vo` is a `voyageai.Client`. The method takes a list of strings along with a model name and an input type. Its result carries the vectors in `embeddings`, so `result.embeddings[0]` is the vector for the first text:

```python
import voyageai

vo = voyageai.Client(api_key=VOYAGE_API_KEY)
texts = ["Sample text 1", "Sample text 2"]
result = vo.embed(texts, model="voyage-2", input_type="document")
print(result.embeddings[0])
print(result.embeddings[1])
```